**I assumed `turn.step` fires once per prompt, but my mod logs it several times for one question. Why the repeats?**

That event tracks model requests, not prompts. In a Claude Code mod, `turn.step` fires whenever Claude Code is about to send one request to the model, and a turn (everything Claude does in answer to one prompt) that includes tool calls makes several requests. Subagents add to the count, because the hook runs for their requests too, with `e.agentId` set. Check `e.agentId` when you want only the main conversation.

At each step, your hook has three options: read that request's token usage, send the request to a different model with `next({ ...e, model })`, or answer without calling the model. The event streams, so write the hook as an async generator.